A freelance developer has been hired to fix a tutoring app whose live video lessons on Android keep misbehaving. Before spending a weekend stepping through code, she wants a short list of things to rule out.

The Video SDK Android 5-Minute Preflight Runbook is written for that moment. It belongs to the partner-built Zoom plugin, a Claude plugin for planning, building and debugging Zoom integrations, in Anthropic's `anthropics/knowledge-work-plugins` GitHub repository. The file is at `partner-built/zoom-plugin/skills/video-sdk/android/RUNBOOK.md`, and its opening instruction is "Use this before deep debugging."

She may wonder whether the skill depends on this file. It does not: the runbook describes itself as an operational convention that is recommended, not a required skill file. The entrypoint of the skill is `SKILL.md`. She can treat the runbook as a first pass over her Zoom Video SDK Android integration and move to deeper debugging afterwards.